Identifying which organization is connected takes permission for `get_viewer`, and running GraphQL queries and mutations against Tres Finance takes permission for `graphql_query` and `graphql_mutation`. Both reading and writing must further be allowed on the `erp`, `report`, `transaction`, `subTransaction`, `internalAccount` and `integrationAccount` entities. Together these make up the permissions that the tres-finance MCP server should have for `tres-erp-rule-suggestions`, a Claude Code skill in the TRES Finance plugin.